**My plan is to have Claude install a library at the start of each code execution run. Will that work?**

No. The Claude API code execution tool performs every operation inside a secure, sandboxed container, and that container has no internet access. Without a network connection, Claude cannot download packages at runtime, so the libraries available to its code are only those already installed in the container.

The restriction covers both of the tool's capabilities, Bash commands and file operations, since all of it happens in the sandbox. When you design a task for a model such as `claude-opus-5-6` with `code_execution_20250825`, build it around the pre-installed libraries rather than a download step.